What matters most for the workload: quality, efficiency, or some of each? That question settles the pick among Voyage AI's recommended general-purpose embedding models, which turn text into vectors for tasks like semantic search. A project that puts speed and a low bill first should take `voyage-4-lite`. One that wants the best quality should take `voyage-4-large`. When neither goal dominates, the balanced choice is `voyage-4`.